Marisol runs a small catering business and has used one AI chatbot for a long while. It knows how she likes her menus worded and what her business is about. She wants to try Claude, but she dreads explaining all of that again from the beginning.

Anthropic addresses this on its page "Switch to Claude without starting over," at claude.com/import-memory. The page presents a memory import feature, which brings a user's preferences and context from other AI providers into Claude. According to Anthropic, it takes one copy-paste into Claude: Claude updates its memory and picks up where the user left off.

In practice, Marisol first pastes the prompt that Anthropic provides into a chat with her current AI provider. She then copies the results and pastes them into Claude's memory settings, which is the step that makes Claude update its memory.